A Ruby app that writes brewery tasting notes copies its Claude key into `x-api-key` on every outgoing call, to satisfy an old proxy. The developer then learns that the proxy sometimes redirects from `http` to `https` and asks whether redirected calls should get the key as well.

The Ruby Anthropic SDK for API version `2026-10-21` carries the key in `Authorization` and drops that header when it follows a redirect to another origin. A move from `http` to `https` on the same host counts, so the key is dropped there too. A middleware that moves the key should first check that the request carries it:

```ruby
send_x_api_key = lambda do |req, nxt|
  next nxt.call(req) unless req.headers["authorization"] == "Bearer #{api_key}"
  nxt.call(req.with(headers: {**req.headers.except("authorization"), "x-api-key" => api_key}))
end

client = Anthropic::Client.new(api_key: api_key, middleware: send_x_api_key)
```

The lambda's first line passes a request without the key, such as a redirected one, along untouched.